Amara builds an online shop, and her rule against logging statements fires whenever an edit touches the login form or the product catalog. The warnings have become noise.

Her rule belongs to the hookify plugin in anthropics/claude-plugins-official, which shows a message when a regex pattern matches. The plugin's writing-hookify-rules skill names her problem as a common pitfall: a pattern that is too broad.

```yaml
pattern: log    # Matches "log", "login", "dialog", "catalog"
```

Those three letters appear inside each of the longer words, so all of them trigger the rule. The skill recommends a tighter replacement:

```yaml
pattern: console\.log\(|logger\.
```

This version matches either "console.log(" or "logger.", since `|` means OR and the backslashes make the dots and the parenthesis literal. The words "login", "dialog" and "catalog" contain neither string.